Amazon Bedrock (bedrock-runtime) lists these models for keep-tail compaction, the beta that summarizes older turns and keeps recent ones word for word: Claude Fable 5.2, 5.1 and 5; Claude Mythos 5.2 and 5.1; Claude Opus 5.6, 5.5, 5, 4.8, 4.7 and 4.6; Claude Sonnet 5.6, 5.5, 5 and 4.6; and Claude Haiku 5.5. Access is through the InvokeModel API. Claude Mythos 5 and Claude Mythos Preview are not on this list.